An application that moves its Claude traffic from Amazon Bedrock to Microsoft Foundry, or from the Claude API to Claude Platform on AWS, keeps the ability to cache prompt prefixes. The same holds for Amazon Bedrock (bedrock-runtime) and for both forms of Claude Models on Google Cloud, Anthropic managed and Google managed. On each of these seven platforms, prompt caching through the Messages API is listed as Available, not beta, and it covers all models.